**Region extraction in the Zoom plugin's RTMS webhooks reference**

The Zoom plugin's RTMS webhooks reference includes a short snippet that pulls the region code out of a Zoom RTMS server URL. It takes the hostname, splits it on `-`, keeps the second part and removes the digits. The reference pairs this with a tip for production: route webhooks to workers in the same region as the Zoom server.

```javascript
// Extract region from server URL
const hostname = new URL(serverUrl).hostname;  // rtms-sjc1.zoom.us
const region = hostname.split('-')[1].replace(/[0-9]/g, '');  // sjc
```